`settings.environment_id` is a read-only string in the Anthropic Terraform provider's `anthropic_beta_claude_tag_slack_workspace` data source, and it can hold two kinds of value. One is the environment that Claude's sessions run in, which starts with `env_`. The other is the identifier of a self-hosted runner pool, which starts with `ccpool_`.

```hcl
output "environment_id" {
  value = data.anthropic_beta_claude_tag_slack_workspace.main.settings.environment_id
}
```